The developer of a restaurant booking assistant decides that it should stop launching background jobs of many agents. They update the agent with the setting sent as `null`, expecting that to clear it, yet new sessions can still start those jobs.

In Claude Managed Agents (beta), `null` means "take the default", and the default for `workflows` under the `multiagent_20261001` type is enabled. Sending `null` therefore turns dynamic workflows on. Turning them off requires an explicit value, shown here in JSON:

```json
{
  "multiagent": {
    "type": "multiagent_20261001",
    "workflows": { "type": "disabled" }
  }
}
```

The setting stays off until an update turns it on again. The `subagents` setting, which controls direct delegation to other agents, behaves the same way: `{"type": "disabled"}` turns it off and `null` turns it on. This type isn't available on Amazon Bedrock.